Two requests land on the desk of a developer at a moving company. The dispatch team wants its quote tools at `mcp.example.com` and everything under that name opened up with one line, and operations mentions that the same machine also runs an admin panel.

In self-hosted Claude Managed Agents, each entry in `mcp.allowed_hostnames`, the allowlist of Model Context Protocol (MCP) hosts, matches one exact hostname. Allowing `mcp.example.com` does not allow its subdomains, so each of those needs its own entry. The admin panel matters too: an entry with no port lets anyone who can save an agent point it at any port on that host. Because this host runs other services, the entry should carry the port:

```yaml
mcp:
  allowed_hostnames:
    - mcp.example.com:443
```